An inherited design file is giving Sofia trouble. She has joined a museum's digital team, and the ticketing screens she took over are full of badly labelled pieces and leftovers that nobody uses. She wonders whether an assistant has commands for locating, copying, relabelling and removing individual parts of a design.

The Wonder plugin, which connects Claude to a design canvas built on real HTML and CSS, lists six tools for working with elements. Three are named for looking things up: `find_elements`, `get_element_code` and `get_element_tree`. Three are named for changes: `duplicate_elements`, `rename_elements` and `delete_elements`. The mix matches Wonder's description of a canvas that Claude can both read and write to, where it inspects existing designs and edits them in place. For Sofia's cleanup, the names closest to her needs are `find_elements`, `rename_elements` and `delete_elements`.